**Claude on Microsoft Foundry from a .NET app: which package, which client, and how do credentials get in?**

Install the `Anthropic.Foundry` NuGet package, which is how the Anthropic C# SDK supports Microsoft Foundry, and use its `AnthropicFoundryClient` class.

```bash
dotnet add package Anthropic.Foundry
```

For credentials there are two choices. You can use `DefaultAnthropicFoundryCredentials.FromEnv()` to take them from the environment, or you can supply explicit credentials to the client yourself. The SDK's cloud platform support comes in separate NuGet packages, so look for the Foundry client in `Anthropic.Foundry`, and reference that package in your project before writing the client setup.